**Q: Which `tool_choice` values stop working when I swap Claude Opus 4.8 for Claude Opus 5.6?**

The two that force tool use: `any` and `tool`. Claude Opus 5.6 answers either type with a 400 error:

```text
tool_choice: type "tool" and "any" are not supported for this model.
```

The token counting endpoint rejects them too, so check those calls along with your Messages API requests. Search for the field under its SDK name: `toolChoice` in Java and PHP, `ToolChoice` in C# and Go. The same change awaits code that forces tool calls on Claude Opus 5, 4.7, 4.6, 4.5, 4.1, or Claude Sonnet 5. Switch to `auto` with strict tool use or structured outputs, and handle responses where Claude Opus 5.6 calls no tool.